While reading a vendor contract, a commercial attorney finds a clause that rests on the arrangement for sending personal data from the European Union to the United States. She wants to know whether that arrangement can still be relied on.

The Privacy Currency Watch, a reference file in the privacy-legal plugin of Anthropic's claude-for-legal repository, covers it under cross-border transfers. According to the file, last verified on 2026-05-10, the EU-US DPF (Data Privacy Framework) has been in force since July 2023. It is also subject to litigation that the file calls Schrems III. For that reason the instruction is to "verify it's still valid before relying." The start date alone does not tell the attorney the framework's status on the day she reviews the clause.